**Where each multiagent setting lives: agent call versus session call**

Two Python SDK calls set up a multiagent session in Claude Managed Agents, and each owns different settings. Both are beta calls, and the SDK attaches the `managed-agents-2026-04-01` header to them with no extra header needed for multiagent use.

**On `client.beta.agents.create`: who can be delegated to.** The `multiagent` argument defines the roster, the set of agents a coordinator may hand work to. For an agent that delegates to copies of itself, the value is:

```python
multiagent={"type": "multiagent_20261001",
            "subagents": {"type": "enabled", "predefined_agents": [{"type": "self"}]},
            "workflows": {"type": "enabled"}}
```

- `type` is `multiagent_20261001`.
- `subagents.predefined_agents` is the roster.
- `workflows` controls dynamic workflows, which suit jobs with many pieces.

Growing the roster also happens on the agent side. Create a second agent on a smaller current-generation model, keep its `system` prompt narrow, grant it just the tools it needs, and put its ID next to `self`, as in `"predefined_agents": [worker.id, {"type": "self"}]`.

**On `client.beta.sessions.create`: how this run executes.** Here `agent` is the coordinator and `env` is an existing environment:

```python
session = client.beta.sessions.create(
    agent=agent.id,
    environment_id=env.id,
    async_tools={"type": "enabled"},
    budget={"type": "limit", "max_list_cost": {"amount": "2500", "currency": "USD"}},
)
```

- `agent` and `environment_id` take IDs.
- `async_tools` is set to `{"type": "enabled"}`.
- `budget` caps spending, workflow runs included, with `amount` written in cents, so this one stops at $25.00.

The session call names only the coordinator. Delegated agents run as threads inside that one session, sharing its container and filesystem while each keeps its own conversation history.